A former teacher has designed a weekly homework planner that parents print at home. Nothing gets packed or posted, and she wants the shop entry to make plain what files a buyer will get.

Her task matches the `digital-listing` skill in the Create Listing for Etsy plugin, which is available in the Claude marketplace. The skill creates an Etsy listing for a digital download, meaning a product delivered as files. Examples include a printable, a template, a pattern, an SVG or a planner. The listing it creates has clear file details and no shipping. The skill is used when the buyer receives files instead of a parcel, which describes the homework planner and would equally describe a crochet pattern or a cutting file in SVG format.